To find out which options are available when scoring a plugin against Claude Code, add the `--help` flag to the evaluation command in the terminal. This is the route that the claude.com changelog gives for viewing the options of `claude plugin eval`, the command that runs a plugin's eval suite and returns reproducible results. The full invocation looks like this:

```
claude plugin eval --help
```